**Migration checklist: leaving `claude-opus-4-5` in the Claude Messages API**

The `model` value `claude-opus-4-5` is deprecated in the Claude Messages API (`POST /v1/messages`) and will reach end-of-life on January 22, 2027. The recommended replacement is `claude-opus-5-5`.

**Find affected requests.** Search configuration for `claude-opus-4-5`. The dated value `claude-opus-4-5-20251101` has the same deprecation, the same end-of-life date and the same migration target.

**Avoid matching too widely.** A search for "4-5" also finds `claude-haiku-4-5` and `claude-haiku-4-5-20251001`. Those are accepted Haiku values, and the Opus deprecation notice does not name them. The Haiku family also includes `claude-haiku-5-5`, the fastest model for high-volume, real-time tasks.

**Change the parameter.** The `model` field names the model that will complete the prompt:

```json
{
  "model": "claude-opus-5-5",
  "max_tokens": 1024,
  "messages": [{"role": "user", "content": "Hello, Claude"}]
}
```

**Understand the target.** `claude-opus-5-5` shares its description with `claude-opus-5-6`: powerful intelligence for coding, knowledge work and long-running agents. Four other Opus values, `claude-opus-5`, `claude-opus-4-8`, `claude-opus-4-7` and `claude-opus-4-6`, are described as powerful intelligence for long-running agents and coding, without the mention of knowledge work.

**Recheck settings that depend on the model.** The maximum value of `max_tokens` differs by model. Requests that end with a partial `assistant` message, a technique called prefill, return a 400 error on models that do not support prefill, so such requests need checking against the new model.